A developer writes a reusable Slack housekeeping tool that several companies run against their own Claude Enterprise organizations. The tool always switches Claude off in a channel before taking the channel out of Claude Tag, and she wonders whether that order suits every organization.

It doesn't. The Claude Tag API, in beta for Claude Enterprise organizations only, usually needs Claude off before a channel removal and otherwise returns `400` with `slack_channel_enabled`. An organization with a restricted compliance configuration, such as zero data retention, can't turn Claude off through the API. Its removal request removes the channel even while Claude is on.

For such an organization, the tool should skip the switch-off step and send the removal directly. It also can't count on Claude being on to block a mistaken removal. Group direct messages, and channels with certain owner-managed settings, still return `400` with no `error_code` for every organization.